Subagents leave the steering with the agent that a Claude Managed Agents (beta) session runs: it hands out each task, reads what comes back and chooses the next step. Dynamic workflows move the steering into code. Claude writes a program, and that program orchestrates the agents with no direct involvement from Claude while passing context and results from one agent to another programmatically. Who directs the work is the main distinction between these two ways of handing work to other agents.